Devon owns a landscaping company and is deciding whether he can afford another crew member. Some of his income has been billed; some is quotes that customers haven't accepted. A single total would make the hire look safer than it is.

The growth-pulse skill in Anthropic's small-business plugin (anthropics/knowledge-work-plugins) warns against reporting CRM deal value as revenue. Pipeline means open deals, and weighted pipeline is a forecast. Placed next to real revenue in the same format, it reads as money in the bank. The skill's bad example shows "Revenue — USD 214,000", which blends invoices with USD 128,000 of open pipeline. Its good example separates them:

```
Revenue — USD 86,400 (invoiced)
Pipeline — USD 128,000 open, weighted USD 41,000 (forecast, not booked)
```

Claude is told to label the forecast every time, because owners plan hiring off these numbers.